**Sending 720p or 1080p video from a browser with Zoom**

A developer who wants 1080p from a Zoom Video SDK for Web app sets two flags when starting video, while 720p needs only one. The Zoom plugin's reference in anthropics/knowledge-work-plugins advises always checking HD support before enabling it. The flags, `hd` and `fullHd`, go to `startVideo()` on the media stream:

```javascript
// 720p
await stream.startVideo({ hd: true });
// 1080p
await stream.startVideo({ hd: true, fullHd: true });
```

To subscribe to a specific quality, such as 720p, the app passes a `VideoQuality` value to `attachVideo()`:

```javascript
await stream.attachVideo(userId, VideoQuality.Video_720P);
```